**Two Claude apps, two caching puzzles. What should I change?**

*App A puts per-request details in the system prompt ahead of my cache breakpoint. App B caches well, except for some misses in concurrent batch requests, so I assume something there is breaking the cache.*

Fix App A and leave App B alone. With prompt caching on the Claude API, the breakpoint marks the end of the prefix you want reused, and anything dynamic placed above it is the classic pitfall. Relocate those per-request details into the user turn so the prefix stays static.

App B's misses come from concurrent batch requests, and those aren't cache breakers, so there's no bug to hunt down. When a cache is already reading well, it needs no change at all.